**Q: We've never published anything on our invention. We did show it to one customer under an NDA, though. When ip-legal invention-intake asks about public disclosure, I can leave that out, right?**

No, mention it. The public-disclosure question in the `/ip-legal:invention-intake` skill, part of Anthropic's claude-for-legal repository, lists that case by name. It asks whether the invention has been published, sold, offered for sale, demonstrated at a conference, shown to a customer under an NDA, posted to a public repo, written up in a paper, or included in a product release note. If any of these happened, the question also asks when and where. This is the fifth of the seven intake questions the skill has Claude ask when no disclosure has been pasted or uploaded.